The 3-statement-model skill in Anthropic's anthropics/financial-services repository gives Claude seven Cash Flow Statement checks. Net Income at the top of CFO (cash flow from operations) matches the Income Statement. Non-cash add-backs such as D&A (depreciation and amortization) and SBC (stock-based compensation) tie to their source schedules or statements. Working capital changes have correct signs: an increase in an asset is a use of cash and is negative. CapEx ties to the PP&E schedule or fixed asset roll-forward. Financing activities tie to Balance Sheet debt and equity changes. Ending Cash matches Balance Sheet Cash, and Beginning Cash equals prior period Ending Cash.